**I'm new to managed agents. In the Pitch Agent template from anthropics/financial-services, what are the research and modeling workers allowed to use?**

The Pitch Agent template divides its job among leaf workers, each with its own tools and connectors. The `researcher` worker has two tools, `Read` and `Grep`. The `modeler` worker has `Read` and `Bash`, and its `Bash` is sandboxed.

Both workers can reach the same two data connectors, CapIQ and Daloopa, and in both cases that access is read-only. Neither `researcher` nor `modeler` has the `Write` tool, which in this template belongs only to the third leaf worker, `deck-writer`.